**New to Claude Tag. If it learns something in one Slack channel, will it bring that up in a different one?**

That depends on whether the first channel is public or private. Claude Tag, the Claude app that works in Slack channels, maintains its memory notes separately for each channel. When it works in a public channel, it can additionally save workspace notes, and those shape its replies in all channels across that workspace. So something picked up in a public channel may influence an answer elsewhere. Private channels behave differently: notes from a private channel remain in that channel's own store, and Claude doesn't read them anywhere else.